**Q: Logs just say "request-7 failed". How can I see what sort of failure a Claude Message Batch request hit? Rust.**

Use the value inside the `Errored` variant. In the Anthropic Rust SDK, a failed request's result line matches `MessageBatchResult::Errored(result)`, and the failure is in `result.error`. Convert that with `anthropic::ErrorEvent::from(&result.error)`, then call `.kind()` on the converted value:

```rust
let id = line.custom_id;
match line.result {
    MessageBatchResult::Errored(result) => {
        eprintln!("[{id}] {:?}", anthropic::ErrorEvent::from(&result.error).kind());
    }
    other => eprintln!("[{id}] {}", other.kind()),
}
```

The conversion takes a reference, so keep the `&` before `result.error`, and print the kind with the `{:?}` format. Logging `line.custom_id`, the label you assigned to the request, beside it shows which request had which kind of error.